# Worked example: predicting routing profile calls from the Roles pattern

Several Zoom Contact Center API resources use a two-path layout: a collection path for the whole set and an item path that ends in an ID. This example compares two tags from the endpoint inventory in the partner-built Zoom plugin (`anthropics/knowledge-work-plugins`), Roles and Routing Profiles, each of which has 10 operations.

**Start with roles.** The collection `/contact_center/roles` takes GET to list (`listRoles`) and POST to create (`createRole`). The item path `/contact_center/roles/{roleId}` takes GET to read (`getRole`), PATCH to update (`updateRole`) and DELETE to delete (`deleteRole`). That accounts for five of the tag's ten operations.

**Apply the layout to agent routing profiles.** Suppose a developer needs to list these profiles, read one and update it. Following the same layout gives three calls, and all three are in the inventory:

```
GET   /contact_center/agent_routing_profiles
GET   /contact_center/agent_routing_profiles/{agentRoutingProfileId}
PATCH /contact_center/agent_routing_profiles/{agentRoutingProfileId}
```

The second call carries the operation ID `getAgentRoutingProfile`. Creating a profile is a POST to the collection path, and deleting one is a DELETE to the item path.

**Count the operations.** List, create, get, update and delete make five operations for agent routing profiles. The Routing Profiles tag reaches ten because a second type, the consumer routing profile, supports those same five. The Roles tag reaches ten differently, by adding five further operations for a single resource type.